# How to interview a user before building a skill

Before any files are created, the skill-creator skill from Anthropic's financial-services GitHub repository (financial-analysis vertical plugin) calls for a clear understanding of concrete examples of how the new skill will be used. This is Step 1 of its creation process. A skill, in this setting, is a SKILL.md instruction file with optional bundled resources that gives Claude specialized knowledge or workflows.

**Decide whether the step is needed.** Skip it only when usage patterns are already clearly understood. Updating an existing skill is not enough reason by itself, since the step remains valuable in that case too.

**Ask about scope, usage and triggers.** For an image-editor skill, the guide suggests these questions:

- "What functionality should the image-editor skill support? Editing, rotating, anything else?"
- "Can you give some examples of how this skill would be used?"
- "What would a user say that should trigger this skill?"

**Offer examples and have them checked.** Examples may come straight from the user, or they may be generated and then validated with user feedback. The guide shows the second route with this question: "I can imagine users asking for things like 'Remove the red-eye from this image' or 'Rotate this image'. Are there other ways you imagine this skill being used?"

**Pace the questions.** Too many in one message overwhelm users, so lead with the most important ones and follow up as needed.

**Stop at the right point.** The step ends when there is a clear sense of the functionality the skill should support.

If that functionality spans several variations, frameworks or options, a separate principle in the guide shapes the later writing. SKILL.md then keeps only the core workflow and selection guidance, while each variant's patterns, examples and configuration go into separate reference files.